The **Enterprise Frontier Safeguards** card needs a bucket. On Claude Platform on AWS, an organization without a Legacy Zero Data Retention (ZDR) arrangement adds its bucket after creating the workspace, so it creates the workspace on the Workspaces page and leaves the card unselected. Hold back all requests to that workspace until Enterprise Frontier Safeguards (EFS), which is in beta, has been turned on for it.